**`tool_result` blocks as the home for untrusted output**

The `tool_result` block is where tool output belongs in an application that uses async tools on the Claude Messages API; `system` prompts and plain user `text` blocks are the wrong place for it. Everything a tool returns counts as untrusted. That covers the first result sent for a call, the late result that delivers its outcome afterward, and whatever any other tool returns while a call is running. The practice lowers prompt injection risk but doesn't remove it.